# Engineering log: a TypeScript desktop agent with a hand-written loop

These notes cover a driver that extends `BetaAbstractComputerToolset20260801`, the beta class for Claude's computer use tool in the TypeScript SDK. The project overrides `execute` and runs its own agentic loop in place of the SDK's tool runner.

**Entry 1: types.** The override needs types for its parameters. `name` is a `BetaComputerMemberName` and `input` is a `BetaComputerMemberInput`. Both are imported from `@anthropic-ai/sdk/resources/beta`.

**Entry 2: the constructor fails.** The class defines no keyboard method, yet construction ends in a configuration error. The override is the cause: a class that overrides `execute` counts as implementing `type`, `key`, and `hold_key`. There are two ways out. One is to pass a `confirm` callable that approves or refuses calls. The other is to turn those three tools off with `configs`. The agent has to type, so we pass `confirm`.

**Entry 3: a path in an error.** An exception from the display wrapper names a local file. The SDK leaves local paths visible in a computer tool's error text, and in the text a tool returns. Claude reads both, up to a cut at 4,096 characters. Each tool now catches its exceptions and throws `ToolError` with our own wording.

**Entry 4: calls after a failure.** When one computer call fails, the tool runner doesn't run the turn's later computer calls and answers them with a fixed sentence. Our loop must send that exact text:

```text
Not executed: an earlier computer action in this turn failed.
```

Skipped browser calls get a different text, so this string is for computer calls only.